One of the values generated for a pushed authorization request in the Sign in with Claude beta stays behind when the back end posts to `/v1/oauth/par`. It waits in the user's session until the code exchange, and only a value derived from it is pushed. This Python code, using `secrets` and authlib, creates both:

```python
code_verifier = secrets.token_urlsafe(64)
code_challenge = create_s256_code_challenge(code_verifier)
```

The pushed JSON body includes `code_challenge`. The value held back is `code_verifier`, the code verifier.